Nadia's marketing agency signs in with Okta. Each Claude Desktop login attempt redirects to a different local port, and Okta requires an exact match with the address she registered.

By default, Claude Desktop on third-party (3P) uses a free loopback port each time. That suits Entra ID, which accepts any loopback port, so Entra administrators leave the setting unset. For a provider that requires an exact port match, such as Okta, the integer `redirectPort` in the `inferenceIdpOidc` object (since version 2.7032.0) fixes the port. Nadia picks one, 8400 in her case:

```json
{
  "inferenceIdpOidc": {
    "clientId": "<client-id>",
    "issuer": "https://<issuer>",
    "redirectPort": 8400
  }
}
```

She then registers `http://127.0.0.1:8400/callback` in Okta, following the pattern `http://127.0.0.1:<port>/callback`. If `redirectHost` were `localhost`, the URI to register would be `http://localhost:<port>/callback`.